Relative to what? That question decides how ESM TypeScript code should locate a local file, such as an image bound for the Claude API. If the answer is the script's own location, the directory comes from `import.meta.url` through `path.dirname(fileURLToPath(import.meta.url))`. If the answer is the current working directory, that step is unnecessary, and the bare relative path goes straight into `fs.readFileSync`:

```typescript
import fs from "fs";

// cwd-relative read
const file = fs.readFileSync("./sample.png");
```